"Identify the demand," Step 4 of send mode in the ip-legal `cease-desist` skill from Anthropic's claude-for-legal repository, asks what the client actually wants. It offers seven remedies. Stop means ceasing the infringing use. Account means reporting sales, profits and volumes as a damages baseline. Destroy covers destroying or recalling infringing inventory, and Damages is a monetary settlement. Transfer / assign covers the domain, the account, or the accused mark or copyright. Public correction means takedown of offending content or a public statement. Confirm in writing is a compliance undertaking by a date.